`artifactsDeviceAccessEnabled` is a setting that Claude Desktop v20.3155.1 (2026-12-24) added for third-party (3P) deployments, off by default. With the value `true`, a live artifact, which is a web page that Claude saves, can ask each person for the camera or microphone. It can then save what it captures or send it to Claude. On Windows, the camera works once the app has restarted.